**The 5-10 calendar day window for the review board**

Within 5-10 calendar days is the typical deadline for telling an institutional review board (IRB) about an unexpected, related serious adverse event (SAE), though the IRB's requirements set the actual timeframe. Deaths and protocol deviations that involve increased risk are reportable as well, by email or through the board's submission portal. Once a year, the continuing review carries a summary covering every SAE. This is how Anthropic's clinical trial protocol skill describes IRB reporting in the protocols it helps Claude draft.